**Two jobs of the AG-UI adapter**

The AG-UI adapter links a CopilotKit chat to Claude Managed Agents (beta) in Anthropic's personal finance assistant quickstart. Its first job is mapping: every chat thread corresponds to a managed session, the running agent instance that holds the transcript and runs tools server-side. Its second job is streaming, with replies delivered token by token. A runnable app using the adapter is at `managed-agents/copilot-kit-ag-ui` in `anthropics/claude-quickstarts`.